Admins of a project management product can attach their own tool servers and type any label they like. The stored labels include `tasks-prod`, `calendar_2`, `Équipe ventes`, and one that runs to a full sentence. The developer must decide which to worry about before adopting Claude Opus 5.6.

The product passes these labels as server names to the MCP connector, and Claude Opus 5.6 returns a 400 error for some names that Claude Opus 5.5 accepts. A short name composed only of ASCII letters, digits, hyphens, and underscores needs no change, which clears `tasks-prod` and `calendar_2`. `Équipe ventes` has an accented letter and a space, and the sentence-long label isn't short, so neither falls under that assurance. Each such name should be tested against Claude Opus 5.6, and the server renamed if the API rejects it.